**`claude agents --json`**

`claude agents --json` is the way for a script or another program to read the state of Claude Code background sessions, the conversations that agent view (research preview) lists and that run without an attached terminal.

```bash
claude agents --json
```

Use this command in place of reading the files stored under `~/.claude/jobs/`.